Datadog Agent Observability lets teams build, validate and benchmark prompts, models and configurations. It supplies two means for that work: structured experiments, and evaluation datasets that are generated from production traces. On the product's Claude Marketplace listing, Datadog places this capability under the heading "Ship reliable AI agents faster", which is the benefit the company claims for it.